**`init failed`, then `certificate signed by unknown authority`. Claude Enterprise MCP tunnel, fresh install. Do I need a different setup token?**

A token isn't the documented fix here. When the MCP tunnel setup component logs `certificate signed by unknown authority`, the fix belongs to your forward proxy setup. Open the forward proxy page for MCP tunnels and work through it starting at "Choose what the forward proxy inspects". When you reach the **Continue the deployment** step, pick the case written for a failed setup, since that describes your situation. On Helm, you can confirm the exact message before you start, substituting your install's name if it isn't `mcp-tunnel`:

```bash
kubectl -n mcp-tunnel logs job/mcp-tunnel-setup
```